**Support reply: a Ruby developer on Amazon Bedrock asks about beta status**

> My Ruby app uses the Claude SDK tool runner on Amazon Bedrock. Can I leave beta by choosing another model or platform? And can I later reuse it with Managed Agents?

Thanks for sending your snippet, in which `CalculateSum` is your own tool class:

```ruby
runner = client.beta.messages.tool_runner(
  model: Anthropic::Model::CLAUDE_OPUS_5_6,
  max_tokens: 1024,
  tools: [CalculateSum.new],
  messages: [{role: "user", content: "What is 15 + 27?"}]
)
```

This call creates a tool runner, the SDK helper that executes tools when Claude calls them and manages the conversation state for you.

A model change will not take you out of beta. Whether you stay on `claude-opus-5-6` or move to `claude-sonnet-5-6` or `claude-haiku-5-5`, the status is identical, because the tool runner is beta on every model.

A platform change will not do it either. Your code uses the Messages API, the only API for which all seven listed platforms support the tool runner, from the Claude API through Microsoft Foundry. Every one of those entries covers all models and is marked beta.

Managed Agents raises two separate issues for you. The first is language. Ruby has a tool runner, as do C#, Java and PHP, but none of those four appears among the SDKs with the Managed Agents session tool runner. That list names Python, TypeScript and Go. The second is platform. Amazon Bedrock and Amazon Bedrock (bedrock-runtime) list the tool runner for the Messages API and nothing else. Within AWS, the Managed Agents entry, also in beta, belongs to Claude Platform on AWS.